Before recommending a meeting add-on to her sales team, an IT administrator named Hana wants an exact inventory of what it offers Claude. A tagline is too general for her write-up, so she looks for the specific operations by name.

The Fellow.ai listing in the Claude marketplace supplies them under the heading "Tools." It names five:

- `get_action_items`
- `get_meeting_participants`
- `get_meeting_summary`
- `get_meeting_transcript`
- `search_meetings`

Four of the names begin with `get_` and refer to action items, participants, a summary and a transcript. The fifth, `search_meetings`, is the only one named for searching. The set lines up with the listing's own claim that Fellow.ai lets a user search transcripts, draw insights from summaries and track action items. Hana can copy the five identifiers into her recommendation exactly as they appear at claude.com/marketplace/plugins/fellow-ai.